**Q: I'm fairly new to open source and not a lawyer. Does the claude-for-legal project say anything about who is welcome to take part?**

It does. Anthropic's GitHub repository anthropics/claude-for-legal, which holds reference agents, skills and data connectors for legal workflows, has a Code of Conduct in the file CODE_OF_CONDUCT.md. In it the project commits to a welcoming and respectful environment for everyone who participates. Level of experience is one of the characteristics it names, so being a newcomer is covered. The commitment holds regardless of "age, body size, disability, ethnicity, gender identity and expression, level of experience, nationality, personal appearance, race, religion, or sexual identity and orientation."